A note such as "Source: Bloomberg Terminal, 8/15/2025, AAPL US Equity" records where a hardcoded number in a financial model came from. It follows the pattern "Source: [System/Document], [Date], [Specific Reference], [URL if applicable]" and is placed in a comment or, at the end of a table, in cells beside the number. This documentation requirement for hardcodes is set by the `xlsx` skill in Anthropic's claude-agent-sdk-demos Excel demo.